**For page reads, should my code hand Claude raw HTML or some JSON tree?**

Send text in which every element carries a reference. In Claude's browser use tool (`browser_toolset_20260801`), the member that reads a page is `read_page`, and Claude may call it with input such as `{"filter": "interactive"}`. Your executor, the code that drives the browser and produces tool results, answers with lines like these:

```text
link "Getting started" [ref_2]
textbox "Search docs" [ref_3]
button "Search" [ref_4]
```

In these lines the element's kind comes first, then its label in quotes, then the bracketed reference. Place the lines in a `text` block within the `tool_result` content, and echo `"toolset_name": "browser"` on the result. Claude can act on those references afterward.